Choir librarians upload PDFs of programme notes so that Claude can pull out the text for a website. Most files are digital and a few are scans of paper originals. The developer, unsure which Python library was best, wrote "You can use pypdf, or pdfplumber, or PyMuPDF, or pdf2image, or..." in the instructions.

These instructions are an Agent Skill, guidance in a `SKILL.md` file that Claude reads when relevant. Offering too many options is an anti-pattern there: such a list is confusing, and multiple approaches shouldn't be presented unless necessary. The better form is one default with an escape hatch, meaning a named alternative for a specific exception:

````markdown
Use pdfplumber for text extraction:
```python
import pdfplumber
```

For scanned PDFs requiring OCR, use pdf2image with pytesseract instead.
````

Digital notes go through pdfplumber, and only the scans take the OCR route.